`tools.agent_toolset_20260401.configs.web_fetch.url_sources.server_tool_results.except` is a read-only block in `anthropic_beta_bedrock_agent`, the Anthropic Terraform provider's data source for a Managed Agents agent on Amazon Bedrock. Its one attribute, `tools`, names the tools whose results do not contribute URLs that may be fetched. The list holds between 1 and 128 entries, and each entry has a different name. An empty list is rejected; "all" is the way to leave out no tool's results.

```text
tools.agent_toolset_20260401.configs.web_fetch.url_sources.server_tool_results.except
  tools  (Attributes List)
```